**Foundry direct authentication (Claude for M365)**

Foundry direct is the connection path on which Claude's Office add-in calls the organization's Microsoft Foundry resource directly. It authenticates in one of two ways. Keyless authentication uses each user's Microsoft Entra ID token. Key-based authentication uses the resource API key, which is found in Azure Portal by opening the Foundry resource, going to Keys and Endpoint, and reading KEY 1.